A manuscript-editing tool checks uploads with a simple rule: anything under 750,000 words should fit in a 1M-token context window. After the developer points the tool at Claude Opus 4.8, a 700,000-word fantasy series passes the check but no longer fits.

The rule reflects an older tokenizer, the component that turns text into tokens. Models before Claude Opus 4.7 fit about 750k words in 1M tokens. The current tokenizer, introduced with Claude Opus 4.7, fits roughly 555k words, or about 2.5M Unicode characters, in 1M tokens.

For Claude Opus 4.8, the upload check should use roughly 555k words or 2.5M characters as its guide to a full window, and the 700,000-word series needs to be split. Both figures are approximations, so the threshold should leave a margin below them.